**What exactly am I looking for in CloudTrail, and where?** *First time auditing an S3 bucket that Claude Platform's Enterprise Frontier Safeguards uses for storage.*

Open AWS CloudTrail, switch to `us-east-2`, and go to **Event history**. Use `us-east-2` even when the bucket itself lives in a different region. Find the `AssumeRole` calls into the IAM roles that your Enterprise Frontier Safeguards (EFS) setup created, then check the caller on each one. Every such call should come from the Anthropic AWS account named in your setup file, which is `804820989669` in the Claude Console's setup files. A call from anyone else is something to raise with your Anthropic account team. EFS is in beta.